`/litigation-legal:demand-intake [title]` and `/litigation-legal:demand-draft [slug]` handle outbound demand letters in Anthropic's `litigation-legal` plugin. The intake command gathers context before drafting, for payment, breach, cease-and-desist (C&D), employment separation or preservation letters. The draft command then writes the letter from that intake. It runs an FRE 408 (Federal Rule of Evidence 408) / privilege gate, outputs a `.docx` and writes a post-send checklist.